**I only added our company CA to the self-hosted Claude Managed Agents server and left the mail settings alone. No restart needed, and if there were, it'd be harmless, right?**

Both assumptions are wrong. Trusting your own certificate authority ends with a server restart, exactly as setting up or changing the email settings does.

The restart also has a cost. Risk detection runs a daily check for new high-risk sessions, and restarting the server fails a check that is running at that moment. On Docker Compose the restart command is `docker compose up -d --force-recreate cma-server`; on Kubernetes, follow the procedure for applying a change to the settings file.